**Lowered `temperature` on Claude Sonnet 4.6 and API version `2026-10-21`**

`temperature` is a Claude Messages API sampling parameter that a request on API version `2023-06-01` can lower to get more consistent output from models that accept non-default values, such as Claude Sonnet 4.6. On `2026-10-21` the parameter is removed, so that effect is lost, and no other setting replaces it. A request that relies on a non-default `temperature`, `top_p` or `top_k` has two options: stop sending the parameter, or stay on `2023-06-01`.